**Seeing Claude usage and performance in an observability stack**

A platform team that already runs an observability stack can get Claude usage patterns and performance data into it as a routing task. On certain surfaces the data also contains conversation content, but it should not be treated as the content record, because that role belongs to the Compliance API. This optional, complementary view of how Claude surfaces are running in a Claude Enterprise rollout comes from OpenTelemetry export.